**Spacing out subagent check-in reminders in Claude Code**

Suppose Claude should be reminded to check its running background subagents after 10 minutes, again 30 minutes later, and hourly from then on. Written in seconds, that is `600,1800,3600`, and the final entry keeps repeating. A lone `600` repeats every 600 seconds. Lists like these go in `CLAUDE_CODE_WORKER_CHECKIN_SCHEDULE` (Claude Code v2.1.283 or later, with `CLAUDE_AUTO_BACKGROUND_TASKS` set to `1`):

```bash
export CLAUDE_AUTO_BACKGROUND_TASKS="1"
export CLAUDE_CODE_WORKER_CHECKIN_SCHEDULE="600,1800,3600"
```

Every entry must be plain digits between `1` and `86400`. Anything else makes Claude Code treat the variable as unset, so no reminder is sent.